# Prompt review: three Claude Tag requests, improved

These are Slack messages drafted for Claude Tag, Claude in Slack, each with a reviewer's notes.

**Draft 1**, for a thread that has just settled a question:

```text
@Claude write a doc about this.
```

*Review:* The location is right, since a request belongs in the thread where the discussion happened. The wording gives neither format nor length, so the result will be a guess. Something as concrete as "a one-pager with a decision section" gets the intended result. Revised:

```text
@Claude turn this thread into a one-page decision doc: what we decided, the options we rejected, and why.
```

A customer reply takes the same treatment, with a limit such as "Keep it under 150 words."

**Draft 2**, for a planning cycle whose inputs are scattered:

```text
@Claude make the planning doc.
```

*Review:* Planning material shows up over a month, not in one sitting. Forward each message or idea to a single capture channel when you come across it. When the outline is needed, post there:

```text
@Claude go through everything posted in this channel this month and synthesize it into an outline for the planning doc.
```

**Draft 3**, in a channel whose connections nobody has checked:

```text
@Claude file this as a ticket.
```

*Review:* Filing goes through an issue-tracking connection, so confirm one exists first with `@Claude what can you access from this channel?`. Should it be absent, an admin can add it. The request can then also name the owner to assign and ask for the link.